An organization that wants to manage the Plugins, GitHub repositories, credentials and domains that Claude Tag groups together works with a resource called a Bundle. Each of those four kinds of content has its own endpoints, apart from the endpoints for the Bundle's name, description and instructions. In Anthropic's beta organization API, all of them begin with `/v1/organizations/claude_tag/bundles`, the path for Claude Tag Bundles.